Chiara, a platform engineer, is automating setup for her company's Anthropic organization. After her script registers a key entry from outside, she wants it to run a check on that entry, and she had started sketching a test of her own.

External keys in the Anthropic TypeScript SDK come with a `validate` method. `client.organization.externalKeys.validate(externalKeyID)` sends POST /v1/organizations/external_keys/{external_key_id}/validate and returns an `ExternalKeyValidateResponse`. The remaining methods cover management: `create` is a POST and `list` a GET on /v1/organizations/external_keys, while `retrieve` (GET), `update` (POST) and `delete` (DELETE) address one key by ID.

```ts
client.organization.externalKeys.create({ ...params })                // -> ExternalKey
client.organization.externalKeys.retrieve(externalKeyID)              // -> ExternalKey
client.organization.externalKeys.update(externalKeyID, { ...params }) // -> ExternalKey
client.organization.externalKeys.list({ ...params })                  // -> ExternalKeysPageCursor
client.organization.externalKeys.delete(externalKeyID)                // -> ExternalKeyDeleteResponse
client.organization.externalKeys.validate(externalKeyID)              // -> ExternalKeyValidateResponse
```